**What can still change in the last month before an MCP release**

In the final month before a Model Context Protocol (MCP) specification ships, only two kinds of fixes can be considered: those for critical security vulnerabilities, and those for correctness or interoperability defects that block the release. Even these go in only with approval from a vote of the full Core Maintainer group. A new feature or an optional redesign is ineligible and must not be put to a vote at all. SEP-3398, the MCP process proposal accepted 2026-10-14, names this period hard freeze.